Check two things when a custom tool call on a self-hosted sandbox never returns in the Claude Managed Agents beta. First, find out whether a worker or a client actually serves that tool. Second, see whether the call is waiting for a tool confirmation from you. Either gap stops the session in the same state, which is how you recognize the problem: the session is `idle` and its stop reason is `requires_action`.